**`content` ordering: text block, then image block**

Within a user turn's `content` array, the instruction text belongs ahead of the screenshot image when you use the computer use tool on the Claude API. This order hands the description of the target to the model, such as Claude Opus 5.5, before the image is processed, and click accuracy improves as a result. A turn asking for a click on the Save button would therefore hold that sentence first and the screenshot second.